**I've used plenty of whiteboard integrations, and most stop at drawing. My understanding is that the Vani one for Claude also has tools for database tables. Is that correct?**

That is correct. The Claude marketplace listing for Vani by Zoho names four database tools:

- createDatabaseTable
- createDatabaseTableColumn
- createDatabaseTableQuery
- createDatabaseTableRecord

Going by their names, they cover the table itself, its columns, queries on it and its records. They appear in the same tool list as the diagramming tools, such as createFlowchart and createMindmap. Note that the list also contains a separately named createTable tool, so the plugin has both createTable and createDatabaseTable. The listing shows only tool names, without inputs or further descriptions.